An HTTPS or SSH server that offers nothing newer than older encryption methods, for example DSA keys or finite field Diffie-Hellman key exchange, will become unreachable for commands that Claude runs in Claude Desktop chats and tasks. `git`, `ssh` and `curl` are among the commands concerned. Organizations on Claude for Government or Claude Desktop on third-party (3P) should have such servers updated by January 4, 2027. This is the security change behind the notice that reads "Claude may stop connecting to some older servers".